A ski-trip app's Claude API agent asks for snow depth, lift status and road conditions in a single response, yet the step takes as long as the three lookups added together. The developer finds a loop that awaits each tool in turn.

Several independent tools requested in one response is parallel tool use. It saves time only when the application runs those calls concurrently; a sequential loop gives the saving away. The developer should start the three lookups together and return every result in a single user message, before any text. It is also worth confirming that nothing in the code disables parallel calls, since that removes the benefit too.

Not every tool qualifies. Those with side effects or ordering requirements may need to stay sequential. Reserving a lesson and then charging for it is one such pair.